**An invalid plugin entry was removed from a Bundle**

Removing an entry that wasn't a valid plugin ID from a Claude Tag Bundle can leave the Activity Feed's plugin lists short of the full change. Adding or removing more than the 100 plugins that each list can hold has the same effect. The `ccr_agent_proxy_profile_updated` event flags such cases by setting `plugin_ids_incomplete` to `true`, so `plugin_ids_added` and `plugin_ids_removed` can't be taken as complete. A missing flag value is a separate situation, in which no changed plugins are named. Claude Tag's API is in beta and serves only Claude Enterprise organizations.